**Bounded intake, bounded parallelism, contained failures**

A long list of subtasks is neither accepted without limit nor started all together in Anthropic's orchestration mode example for the Claude API. One cap restricts how many prompts a single `Workflow` tool call may queue, and a second restricts how many subagents execute simultaneously. The PHP port ignores the second cap and processes one subagent at a time. Each prompt passes through the journal of saved results, and a broken subagent yields an error string without ending the run. The two caps are `MAX_TOTAL_SUBTASKS` and `MAX_CONCURRENT`, and together they shape the fan-out step.